An IT administrator is cataloging every integration that his company's staff connect to Claude. For the one that the web team uses, he needs to record how many tools it exposes and whether their names follow a pattern he can note in a single line.

The Webflow plugin for Claude lists 24 tools on its Claude marketplace page. Most of them, 21 in all, begin with the prefix `data_`, as in `data_cms_tool` and `data_pages_tool`. Three names lack that prefix:

```
ask_webflow_ai
asset_tool
designer_tool
```

His entry can therefore state 24 tools, with the `data_` prefix as the rule and those three as the exceptions. One pair is easy to confuse: `asset_tool` and `data_assets_tool` are separate entries in the Webflow plugin's list.